**Our scheduled Claude Managed Agents run builds a weekly report and then emails it. Does the email step mean we should switch the kickoff to `user.message`?**

Keep `user.define_outcome`. That event gives the session a task and a rubric to be graded against, and it fits any session or scheduled run that produces an artifact such as a report, a dataset or a PR. Emailing or posting the artifact afterwards does not change the choice. The `user.message` kickoff applies to a different kind of job, where the work itself is changing records in outside systems, like escalating or closing tickets. Even when a run mixes both kinds, the artifact decides in favor of the outcome.